Architecture debt, as the tech-debt skill in Anthropic's Engineering plugin describes it, is one of six categories of technical debt. Two examples illustrate it: a monolith that should be split, and the wrong data store. The skill records the risk of architecture debt as scaling limits. The Engineering plugin is published in the GitHub repository anthropics/knowledge-work-plugins.